Failures can lag behind an outage of your key management service (KMS). For as long as 1 hour after Anthropic loses its path to your key, Claude requests that store data under it might go on succeeding. They then fail, and the failures last until the key can be reached again. Claude Enterprise users can see this in chat messages and voice mode messages. The pattern is how Claude behaves with an unreachable customer-managed encryption key (CMEK).